**I'm building a chat app on the Claude API and the history gets long. Do I need to mark every message for caching, including Claude's own replies?**

No. Prompt caching works across multiple messages and message types. If you place a cache breakpoint, meaning a `cache_control` field set to `{"type": "ephemeral"}`, on a block in a later message, all previous messages are included in the cached content, whether they are user messages, assistant messages or another type.

Take a conversation with a user message, an assistant reply and a second user message. One breakpoint on that last user message covers all three, and a follow-up request with the same three messages can read the cached work. This is useful for caching a conversation's entire context up to a certain point, provided that content stays identical.